**Q: Does the Kubernetes Operations sample skill in plugin-dev keep everything in SKILL.md? I assumed a skill was just one file.**

No, this one points to bundled files. The Kubernetes Operations skill, part of the `enterprise-devops` sample in the plugin-dev plugin's advanced plugin example (`anthropics/claude-plugins-official`), sends readers to three references for in-depth information: `references/deployment-patterns.md`, `references/troubleshooting.md` and `references/security.md`. For copy-paste manifests it lists `examples/basic-deployment.yaml`, `examples/stateful-set.yaml` and `examples/ingress-config.yaml`.

It also has a script for validating manifests, which it runs like this:

```bash
bash ${CLAUDE_PLUGIN_ROOT}/skills/kubernetes-ops/scripts/validate-manifest.sh deployment.yaml
```

The command starts from `${CLAUDE_PLUGIN_ROOT}`, the variable that Claude Code plugins use for portable path references.